**Q: My understanding is that an MCP app widget is walled off from the chat page's cookies and DOM, and that pointing an image at a remote URL is shaky. Do I have that right?**

Right on both counts. An MCP app widget is interactive UI that the host, the chat application, renders in a sandboxed iframe. The `build-mcp-app` skill, from the `mcp-server-dev` plugin in anthropics/claude-plugins-official, lists among the things widgets cannot do accessing the host page's DOM, cookies or storage.

The same list says widgets cannot load remote images reliably. Its remedy is to inline the images as `data:` URLs on the server side.